A university lab's research software engineer, Tomás, is writing a summary of the permission setting on each tool of the lab's agent. He expects to find a single word per tool and instead finds a nested structure.

He is reading the `anthropic_beta_bedrock_agent` data source of the Anthropic Terraform provider (public beta), which retrieves a Managed Agents agent on Amazon Bedrock. In `tools.agent_toolset_20260401.configs`, the `edit`, `glob`, `grep` and `read` tool configs each carry a `permission_policy`, the permission policy for tool execution. It is not a string. It holds three read-only nested attributes, shown here for `edit`:

```
tools.agent_toolset_20260401.configs.edit.permission_policy.always_allow
tools.agent_toolset_20260401.configs.edit.permission_policy.always_ask
tools.agent_toolset_20260401.configs.edit.permission_policy.auto
```

The same three names, `always_allow`, `always_ask` and `auto`, appear under `glob`, `grep` and `read`. The generated schema lists no fields inside any of the three, so Tomás has no deeper documented value to read for his summary.